`messages` in the second request of Anthropic's cURL tool-use example for the Claude Messages API holds three turns, ordered user, assistant, user. The first is the original question as a plain string. The second is Claude's turn, a content array with a `text` block followed by the `tool_use` block (the tool call). The third is a content array holding the `tool_result` block (the tool's output).

```json
"messages": [
  {"role": "user", "content": "What is the weather in Paris?"},
  {"role": "assistant", "content": [
    {"type": "text", "text": "Let me check the weather."},
    {"type": "tool_use", "id": "toolu_abc123", "name": "get_weather", "input": {"location": "Paris"}}
  ]},
  {"role": "user", "content": [
    {"type": "tool_result", "tool_use_id": "toolu_abc123", "content": "72°F and sunny"}
  ]}
]
```